To adjust a widget that Claude built for an iPhone or iPad, send a request like "Set the goal to 10" in the original chat, or type it into the bottom box after opening the widget in Artifacts, which begins a new chat. Loading failures may bring up "Fix with Claude." The revised version normally installs automatically, except when it needs more access or alters a widget whose content comes from a scheduled task or a chat. Then tap "Update" on the widget and "Allow" or "Update" in the Claude app. This is how custom widgets in Claude for iOS (beta; Pro, Max, Ultra) are edited.